**Testing for WebRTC and Stay Awake support in a Zoom web app**

Whether a browser offers WebRTC, and whether it offers the API behind Stay Awake, can each be answered with one expression in an app built on the Zoom Meeting SDK for Web. For WebRTC, look on `window` for any of three peer-connection names, one unprefixed and two prefixed with `webkit` and `moz`. Stay Awake uses the WakeLock API, so look for `wakeLock` in `navigator`. Both expressions appear in the browser-support reference of the partner-built Zoom plugin for Claude.

```javascript
const hasWebRTC = !!(window.RTCPeerConnection || 
                     window.webkitRTCPeerConnection || 
                     window.mozRTCPeerConnection);

const hasWakeLock = 'wakeLock' in navigator;
```